**I'm wiring up a little dashboard of day-by-day Zoom usage. I figured I could call the daily report with no parameters at all and get something back. Is that how it works?**

No. The REST API Reports reference in the partner-built Zoom plugin for Claude (GitHub repository anthropics/knowledge-work-plugins) marks both query parameters of the Zoom Daily Usage Report as required. The endpoint is:

```bash
GET /report/daily
```

Each request has to carry `year`, which gives the year, and `month`, which gives the month. Neither one is optional, so your dashboard should always send the two together when it asks Zoom for daily usage figures.